`metadata` is the optional argument of `client.beta.vaults.create` that tags a Claude Managed Agents (beta) vault so it can be mapped to your own user records. C# and Go spell it `Metadata`. A vault is one end user's collection of credentials, and in the Python SDK it is created like this:

```python
vault = client.beta.vaults.create(
    display_name="Alice",
    metadata={"external_user_id": "usr_abc123"},
)
print(vault.id)  # "vlt_01ABC..."
```

The call returns the full vault record, which includes `id`, `created_at`, `updated_at` and `archived_at`.